Saved copies of last year's signing files sit in a plant nursery's secrets manager, and the developer of its greenhouse dashboard now wants them back in service on three hosts.

The nursery's Claude Enterprise MCP tunnel runs on Docker Compose with a supplied certificate authority (CA). Returning to the old CA is possible while it is active and has more than 90 days left. From the deployment directory on the first host, with `/path/to` holding the old `ca.crt` and `ca.key`:

```bash
sudo install -m 0400 -o 65532 -g 65532 /path/to/ca.crt /path/to/ca.key data/own-ca/ &&
  docker compose run --rm -T setup
```

The developer then checks `data/tls.crt` against the old `ca.crt` with `openssl verify`, waits for `TLS certificate reloaded` in the `mcp-proxy` logs, and copies the certificate to each added host. All of this finishes before anyone revokes the new CA. The old CA stays unrevoked, and the unused certificate is revoked last.